`client.files` and `client.beta.files` overlap when handling files for Claude Managed Agents (beta). Upload and download work on either namespace. The session-scoped list is the call that uses the `beta` namespace, and it does so only to carry the `managed-agents-2026-04-01` header that the `scope_id` session filter requires. The header is not added automatically, so the TypeScript call names it:

```ts
client.beta.files.list({
  scope_id: session.id,
  betas: ["managed-agents-2026-04-01"],
});
```